**Q: I assume payroll-prep is useless without Gusto or QuickBooks hooked up? And what if it's hooked up but no employees come through?**

That assumption is mistaken. The payroll-prep skill in Anthropic's small-business plugin tells Claude not to treat a missing connector as a blocker: a spreadsheet going in and a validated run sheet coming out is a designed path. The second case has its own rule. If a connected payroll source reports employees but returns none, the skill tells Claude not to stage a run from it. Claude says that the payroll source is not delivering and uses the spreadsheet path instead. The skill's reasoning is that "a connected badge is not data."